**Q: Our sensor historian and our maintenance system don't agree on timestamps, and honestly nobody here trusts either clock. What will Claude for Manufacturing's root-cause-capa skill do with that?**

It deals with the clocks before anything else. The skill tells Claude to assemble the evidence window, meaning the data around the event, and to verify time alignment first. If the clocks of the different systems cannot be aligned, it refuses to correlate across them. A maintenance event would not be linked to a sensor change on timestamps that could not be verified. The investigation does not simply end there, because Claude is told to say which conclusions still survive. The skill gives lot clustering as an example, since it does not depend on the clocks.